"How far is it, how much climbing is there, and how long will we be out?" A grandmother planning a walk with two young grandchildren needs those answers before she picks a trail. She would also like to see where each option goes and what it looks like, so that she can compare several of them.

Results from the komoot connector for Claude can be shown in a form that suits this comparison. They can appear as an interactive map or as a carousel widget, with route details, photos, distance, elevation, duration, difficulty and links to komoot. Distance, elevation and duration answer her three questions, and difficulty helps her judge whether the children can manage the walk. The photos give her something to show them. When one route looks right, she can follow its link to komoot, whose community-verified route library supplies the connector's routes.